**Q: How does an MCP server tell which of my client's answers belongs to which of its questions?**

By key. In the Multi Round-Trip Requests pattern of the 2026-07-28 Model Context Protocol specification, the server's questions come in an `InputRequests` map, and your client replies with an `InputResponses` map. The keys of `InputResponses` correspond to the keys of `InputRequests`. Each value is the client's result for that request, such as an `ElicitResult`, a `CreateMessageResult` or a `ListRootsResult`.

If the server sent an elicitation under `github_login` and a sampling request under `capital_of_france`, the responses look like this:

```json
{
  "github_login": {
    "action": "accept",
    "content": { "name": "octocat" }
  },
  "capital_of_france": {
    "role": "assistant",
    "content": { "type": "text", "text": "The capital of France is Paris." },
    "model": "claude-3-sonnet-20240307",
    "stopReason": "endTurn"
  }
}
```